A trivia-night question writer wants a script that runs one prompt against every Claude model on Amazon Bedrock's `bedrock-runtime` endpoint, using a single routing prefix so the loop stays simple. Which one covers everything?

In Anthropic's table of Bedrock models, `us` is the only prefix that every model takes. `global` falls one short: the deprecated Claude Opus 4.1 is listed with `us` alone, so its inference profile ID (prefix, period, base model ID) is:

```text
us.anthropic.claude-opus-4-1-20250805-v1:0
```

If the script skips Claude Opus 4.1, `global` covers all the remaining models. The prefix also determines where AWS routes requests and affects pricing, so coverage is only part of the choice. AWS adds prefixes over time, and its Anthropic model cards show the IDs and regions for each model.